**Auto mode's checks move to the server**

Auto mode's checks are moving from Claude Code to the server, and self-hosted runners should be updated before February 16, 2027. Install the latest Claude Code version, v2.1.345 at minimum, even on runners that already have server-side checks on. Try the update first on one runner in its own test environment. If traffic passes through a proxy or gateway, make sure it passes auto mode's checks through. Self-hosted environments are in public beta on Team and Enterprise plans.